**Which Claude models can I run the effort comparison on? I figured it was an Opus-only thing.**

It covers five model families. Anthropic's Claude API example that sends one prompt at each effort level (the token-spend setting) names these models:

- Fable: `claude-fable-5-2`, `claude-fable-5-1`, `claude-fable-5`
- Mythos: `claude-mythos-5-2`, `claude-mythos-5-1`, `claude-mythos-5`, `claude-mythos-preview`
- Opus: `claude-opus-5-6`, `claude-opus-5-5`, `claude-opus-5`, `claude-opus-4-8`, `claude-opus-4-7`, `claude-opus-4-6`, `claude-opus-4-5-20251101`
- Sonnet: `claude-sonnet-5-6`, `claude-sonnet-5-5`, `claude-sonnet-5`, `claude-sonnet-4-6`
- Haiku: `claude-haiku-5-5`

Appearing here doesn't mean that a model has all five levels. Support for `xhigh` and `max` varies, so remove whichever levels your model lacks.